# How the Claude Code base action is built

The `base-action` directory of the anthropics/claude-code-action repository holds a GitHub Action that allows running Claude Code within GitHub workflows. Its README presents it as a foundation for building any custom workflow on top of Claude Code, and describes it as a thin wrapper that installs and runs Claude Code with the inputs the caller provides.

The CLAUDE.md file of the base action names two core components. The first is the action definition, kept in `action.yml`. This file defines the inputs that a workflow passes in, the outputs that the action returns, and the steps that the action carries out. The second component is called prompt preparation and lives in `src/index.ts`; its job is to run Claude Code with specified arguments.

The steps in `action.yml` are composite action steps. A composite action is a GitHub Action that bundles several steps into one unit, and the base action follows this pattern to orchestrate multiple steps. A reader who wants to know which steps the action is made of therefore opens `action.yml`, while a reader who wants the code that runs Claude Code opens `src/index.ts`.

A run of the base action also leaves a record. Execution logs use a JSON streaming output format, and the action writes them as JSON to a file:

```
/tmp/claude-execution-output.json
```